"How would it even know who's interested?" asks Tomás, who runs a two-person web design studio and tracks inquiries in HubSpot.

The lead-triage skill in Anthropic's small-business plugin reads engagement from four HubSpot contact fields:

- `hs_sales_email_last_replied` gives the reply signal.
- `hs_email_open` gives the open count, used only if within 30 days.
- `hs_analytics_last_visit_timestamp` shows a site visit.
- `num_contacted_notes` shows outreach volume.

The skill also pulls `createdate`, but that field feeds the urgency score rather than engagement, because it gives the lead's age. A lead aged 7–21 days, which the skill treats as the prime follow-up window, earns +10 urgency points. For Tomás, replies, recent opens, visits and outreach count make up the engagement picture.